`windows-message-loop.md`, the Windows Video SDK troubleshooting guide in the Zoom plugin for Claude, names a missing Windows message loop as the #1 cause of Zoom Video SDK callbacks not firing. A message loop is the code that retrieves messages from a thread's queue and dispatches them. The callbacks affected include `onSessionJoin` and `onUserJoin`. The guide describes the typical symptom this way: `joinSession()` returns success, but `onSessionJoin()` never fires.